An organization that runs the Claude apps gateway and wants its requests to go to Amazon Bedrock's Mantle endpoint has a dedicated option for that destination. Support arrived on September 25, 2026, with Claude Code version 2.1.283, in the form of a new upstream provider for the gateway. The name of that provider is `mantle`.